Knowing the cloud vendor is not enough to tell which Claude retirement calendar applies. On AWS, Claude Platform on AWS follows Anthropic's statuses and dates, while Amazon Bedrock sets its own. On Google, the Anthropic managed form of Claude Models on Google Cloud follows Anthropic's dates and the Google managed form does not. Microsoft Foundry and the Claude API are both covered by Anthropic's deprecation and retirement schedule.